# Decision Guide: Common Choices When Using Claude Code Action

Claude Code Action (`anthropics/claude-code-action`) runs Claude Code inside GitHub workflows. Its FAQ sets out six best practices: explicit permissions, GitHub Secrets for API keys, specific tool permissions, testing in a separate branch, monitoring of Claude's token usage, and review of Claude's changes before merging. Several everyday decisions follow from them.

**Should many tools be enabled just in case?** The FAQ says no. It recommends turning on only what is necessary, using the `claude_args` input. Even the two MCP servers that the action configures automatically, the GitHub MCP server and the file operations server, need their tools explicitly allowed through `--allowedTools`. A narrow Bash rule looks like this:

```yaml
claude_args: |
  --allowedTools "Bash(npm:*),Bash(git:*)"  # Allows npm and git commands without asking
```

**Is an important pull request a good place for a first trial?** The FAQ recommends otherwise: test in a separate branch before using the action on important PRs.

**Can Claude's changes be merged as soon as they arrive?** The FAQ calls for a careful review of the changes first.

**What if a problem is not explained in the FAQ?** Two resources are suggested. One is the repository's GitHub Issues page at https://github.com/anthropics/claude-code-action/issues. The other is the set of example workflows linked at https://github.com/anthropics/claude-code-action#examples.